**Q: If Explore never loads my CLAUDE.md at startup, are my project rules just lost? It keeps searching our `vendor/` folder.**

Most rules aren't lost. In Claude Code, Explore, Plan, and subagents with `omitClaudeMd` set start without your CLAUDE.md files, but the main conversation still has them when it reads the subagent's results. For that reason most rules never need to reach the subagent itself.

Your `vendor/` rule is one that does need to, since it governs what the subagent does while it works. Restate it in the prompt you give Claude when delegating:

```text
Use a subagent to research the authentication module, and have it ignore the vendor/ directory
```